**Safety data bucket: messages sent before it was in use**

The point at which a workspace started using its safety data bucket can affect which flagged messages the Safety Cases API returns. A message sent before that point is a possible cause of a lasting 404 on Claude Platform on AWS or Claude Models on Google Cloud (Anthropic managed). On Claude Platform on AWS, a read of such a message can also keep returning 503.